Security considerations accompany one particular tool on Claude Platform, so a team that plans to add it to a Claude API integration has those to read in addition to the technical material. That technical material consists of a schema for the tool and a reference implementation. The tool that brings this combination of schema, reference implementation and security guidance is the Bash tool.